Keeping one voice across a talking-avatar video made of several generated clips comes down to a fixed rule: the audio extracted from the first segment is always supplied to all subsequent segments through the `--reference-audio` flag. Each clip is a separate call to Seedance 2.0 R2V, the reference-to-video model, and ffmpeg with `-c copy` joins them at the end. This is how the UGC video pipeline in the QuickDesign skill, which drives the QuickDesign CLI, builds its videos.